**Q: Our interviews go fine, but afterwards everyone just chats and nobody settles anything. Does Anthropic's HR plugin offer anything for that stage?**

It does. The interview-prep skill in the human-resources plugin, published in Anthropic's GitHub repository anthropics/knowledge-work-plugins, includes a debrief template. The skill describes it as a "Structured format for interviewers to share findings and make a decision." That gives the template two jobs: letting interviewers report what they found, and reaching a decision. The debrief template is one of the four components of an interview plan in the skill, alongside role competencies, a question bank and a scorecard.